**Picking a Claude model and checking a prompt**

*Question:* I keep tweaking my prompt and going back and forth between Claude models, and I'm deciding by gut feel. Do I need some huge benchmark to settle it?

*Answer:* A small eval is a workable way to do it. An eval (short for evaluation) is a test of how well a prompt and model perform, and the approach here is to run it on your own data. One small eval serves both purposes you mention: testing your prompts and choosing a model. Claude Academy teaches this method in its "Build with Claude" collection, available at academy.claude.com/collections/build-with-claude.